`bundle add anthropic` installs Anthropic's Ruby SDK for use with Claude in Microsoft Foundry. With Microsoft Entra ID authentication, the Ruby client is handed a token provider. The provider that Anthropic documents obtains its tokens from the Azure CLI, so using that provider means the Azure CLI has to be installed. PHP has its own install command, which pulls in Anthropic's SDK and Guzzle together:

```bash
composer require "anthropic-ai/sdk" "guzzlehttp/guzzle:^7"
```